Title, non-infringement, merchantability, and fitness for a particular purpose are the four named warranties or conditions that a contributor to Anthropic's Claude for Legal project disclaims. That list is not exhaustive, since contributed work is supplied "AS IS," with no express or implied warranties or conditions of any kind. The disclaimer holds unless required by applicable law or agreed to in writing. It appears in section 6, headed Support and Warranties, of the Individual Contributor License Agreement v2.2 that contributors to Claude for Legal enter into with Anthropic, PBC.